**Writing a fallback path for thinking titles on Amazon Bedrock's `bedrock-runtime` endpoint. Which models need it, and what should the retry send?**

Plan it for Claude 4.6 and earlier models: Claude Opus 4.6, Claude Sonnet 4.6, Claude Opus 4.5 and Claude Haiku 4.5. On `bedrock-runtime`, these might reject the `thinking-display-titles-2026-12-01` beta header with a 400 error. That header enables thinking titles, the short status lines streamed while Claude thinks. The rejection is possible, not certain.

When it happens, the retry should omit the header and set `thinking.display` to another value. Make both changes together, since `"titles"` sent without the beta header also returns a 400 error.